# Before and After: What Changed When Wiz Replaced Its Python PDF Parser

Wiz, a cloud security company with a Go codebase, used Claude Code to migrate pypdf, an open-source Python PDF library, into Go. Anthropic's customer story on Wiz reports the following changes for the Data Security Posture Management (DSPM) team, which scans customer files for security issues.

**Runtime.** *Before:* pypdf ran inside a resource-intensive sandbox, essentially a mini virtual machine, which hurt performance and could not run everywhere. *After:* the Go library, deployed to production within days, fully replaced the sandboxed Python solution.

**Speed.** *Before:* the Python implementation set the baseline. *After:* PDFs are processed at least 2x faster.

**Consistency.** *Before:* some environments used sandboxed Python and others relied on incomplete Go packages, so one file could yield different results from different tools. *After:* the fragmented implementations were consolidated into a single codebase that runs consistently on CLI tools, cloud buckets, and virtual machines. For customers, the story says, this means consistent, faster scanning results regardless of where their files live.

**Control.** *Before:* some issues in the open-source library, such as inadequate Hebrew language support, were unfixable for the team. *After:* the team has full ownership of its PDF parsing for the first time and can patch such issues directly.

The story also gives two company-wide measures that reach beyond this project. Merged pull requests among Wiz's top 100 contributors rose 1.5x after the adoption of AI coding tools, and more than 90% of its engineers use Claude Code daily.